A Claude for Government tenant administrator reading totals for a past period on the beta **Analytics** page in the tenant admin portal should know two rules. First, the totals include usage from organizations that are no longer active, because the page lists deactivated organizations with the rest. Second, each organization is matched to the account it uses today, whichever days the report covers, and that current account is what the page shows as its billing account.